**I'm fixing a mistake in the MCP spec. I should edit the newest dated folder, since that's the current version, correct?**

No, make the edit in the draft folder. In the Model Context Protocol (MCP) specification repository (github.com/modelcontextprotocol/modelcontextprotocol), the dated folders hold versions that have already been released.

A fix to the specification goes here:

```
docs/specification/draft/
```

A fix to the versioned guides goes here:

```
docs/docs/draft/
```

The two paths look alike, so check which text you are correcting before you commit. Keep each change to one concern. If what you are changing is the protocol itself and not a bug or a clarification, it needs a Specification Enhancement Proposal (SEP).